**Q: We run the browser on our side for Claude's browser toolset. How do we tell Claude what the browser looks like after each action, and does it read our JSON as is?**

On the Claude API's beta Messages endpoint, you include a `browser_state` block in the `content` of the `tool_result`. It describes your browser after a browser toolset member call: which tabs are open, which one is active, and any side effects the call produced, such as tabs opened or changes in download state.

The model never sees those raw fields. The server renders the model-visible text from the block.

Placement is restricted in three ways. A `tool_result` may hold no more than one `browser_state` block, the result must not be an error result, and it must be answering a `tool_use` for a browser toolset member.